Code that supplies the first words of the assistant's answer and expects Claude to carry on from them can be met with a 400 error once it targets Claude Sonnet 5.6. The name for that practice is prefill. A team migrating to `claude-sonnet-5-6` from an earlier model should look for it in their requests and compare those requests against the migration guide's "Request requirements," which deals with prefill and other settings that can cause a 400.